A device administrator at a publishing company is scripting a rollout across Macs, Windows PCs and a few Linux servers. She has a skill called `release-notes` that everyone should get in Claude, and needs to know where to drop the file.

For local and SSH sessions in Claude Desktop's Code tab, she deploys it as an enterprise skill, installed once per machine for all of its users. The path depends on the platform of the machine where the session runs:

| Platform | Path |
| :- | :- |
| macOS | `/Library/Application Support/ClaudeCode/.claude/skills/<skill-name>/SKILL.md` |
| Linux | `/etc/claude-code/.claude/skills/<skill-name>/SKILL.md` |
| Windows | `C:\Program Files\ClaudeCode\.claude\skills\<skill-name>\SKILL.md` |

She replaces `<skill-name>` with `release-notes`. A Mac user who opens an SSH session to a Linux server needs the skill at the Linux path on that server, while the same user's local sessions need it at the macOS path on the Mac.